Compliance scopes, the permissions you select for a Compliance Access Key in claude.ai, can be unavailable when you create a key, and the **API** page under **Organization settings** can be missing altogether. Both symptoms have the same two possible causes. One is the signed-in role: the primary owner and organization owners can create these keys, and your role may not be able to. The other is that the Compliance API has not been enabled for your Claude Enterprise organization, which is the first step of setup.